Four kinds of detail are always left out of the message that describes a failed delivery to an Anthropic telemetry destination: TLS details, network addresses, header values and the body of the endpoint's response. To find the likely cause behind a given error, consult the OpenTelemetry export guide. The message itself is the `last_error` attribute, which the Anthropic Terraform provider exposes through its `anthropic_beta_telemetry_destinations` data source.